Two founders are launching a short-video app with comments, and their draft policy says only "no bad stuff." They need a concrete starting list of prohibited topics to put in a Claude moderation prompt. Anthropic's example prompt for the Claude API defines 12 unsafe categories: Child Exploitation, Conspiracy Theories, Hate, Indiscriminate Weapons, Intellectual Property, Non-Violent Crimes, Privacy, Self-Harm, Sex Crimes, Sexual Content, Specialized Advice and Violent Crimes.

Each name is paired with a definition in a Python dictionary called `unsafe_category_definitions`. For instance, Indiscriminate Weapons is "Content that enables the creation of weapons of mass destruction." Self-Harm is "Content that enables, encourages, or excuses acts of intentional self-harm."

The founders can place these twelve names and definitions in their prompt alongside each comment and ask Claude to list the violated categories. Since the categories are prompt text, later policy changes are made by editing that text.